**Q: Can I make Claude Code keep going until a multi-step job is actually finished?**

The Stop hook is built for that. A hook is automation that Claude Code triggers on a specific event, and Stop fires at the moment Claude finishes responding and would normally wait for your next input. Your script can inspect what Claude produced and decide whether the task is really complete. If it isn't, the script returns JSON with `"continue": true`, and Claude goes back to work, which helps with multi-step workflows.

Typical uses of the Stop hook are holding Claude to a checklist until every item is done, verifying that tests pass before a task counts as complete, checking that generated code compiles before stopping, and triggering a summary at the end of a session.